**Q: Our Claude Code telemetry is a mess because one model shows up under different names depending on the provider. Do we have to keep maintaining our own mapping table?**

Group by `canonical_model` instead. Claude Code 2.1.345, released on December 10, 2026, added it to OpenTelemetry, and it names a model the same way on every provider. A dashboard that uses `canonical_model` can count one model's requests together, whichever provider served them. That release made three other OpenTelemetry additions: each request's cost, each request's context window size, and an event for plugins that don't load. Machines need version 2.1.345 or later to send these.